**Getting a `400` when I send `null` to blank out a field in `external_user_details`. What's the right way to clear it?**

You can't clear it. When you update a Claude Platform user profile, each field you send in `external_user_details` replaces its stored value, and the API rejects `null` with a `400`. A stored value can be swapped for a new one but not removed.

The update endpoint is `POST /v1/user_profiles/{id}`, meant for changes to an end customer's details or account status, such as a rebrand or an account suspension. It changes only the fields in your request. `name` and `access_type` replace the stored value when you send them, and fields you omit aren't touched.